**Decision guide: update, archive or delete a Managed Agents session**

Claude Managed Agents offers three operations that alter an existing session (a running agent instance in an environment). Choose by what you need afterwards.

**You want to keep using the session with different settings: update it.** An update can override `title`, `metadata`, and the session-local `agent.tools` and `agent.mcp_servers`. Two fields are more restricted:

- `budget`, the session's spend cap, can only be changed or removed.
- `vault_ids`, the references to MCP credentials, can be supplied only at creation. An update request that sets it is rejected, so a different set of vaults means creating a new session.

If you update `metadata`, keep in mind that it holds your own key-value pairs and allows at most 8 keys.

**The work is over but you still want to read the session: archive it.** An archived session is read-only. Archiving cannot be undone, so do not use it as a pause.

**You want everything gone: delete it.** Deletion permanently removes four things: the session, its event history, its container (the isolated compute instance where tools ran) and its checkpoints.

Archive and delete are operational calls, normally issued from a terminal with the `ant` CLI instead of from application code:

```sh
ant beta:sessions archive --session-id "$SID"
ant beta:sessions delete --session-id "$SID"
```

Neither command has a way back. Before running one, `ant beta:sessions retrieve --session-id "$SID"` lets you confirm that `$SID` names the session you mean.